**Our manager is nervous about picking a Claude model and effort setting without seeing a couple more combinations. Is there a legitimate way to get extra evidence?**

There is exactly one. In an eval-driven cost-reduction search, the model×effort walk tests cells (model and effort pairs) against the incumbent, the current best cell. It finishes when no unprobed cell projects cheaper than the incumbent and the extension trigger is quiet. Probing more cells after that point just "to be sure" is not part of the procedure. The sanctioned way to pay for information outside the walk is the declared quality-reference cell. If your manager wants reassurance, point to that cell's results instead of adding probes after the walk has settled.